A university alumni officer must move thousands of graduates from an old mailing list to a new one in ActiveCampaign. His fear is that the change will set off automatic emails that nobody intended to send.

`data-operations`, included in the ActiveCampaign plugin for Claude, performs bulk contact operations: mass tagging, list migration, field cleanup and data import. His move between lists is a list migration.

The plugin listing also speaks to his fear. It says of `data-operations`: "Always previews changes and warns about automation triggers before executing." By that description, he would see a preview of the changes and a warning about automation triggers, the events that start automated workflows, before the migration is carried out.